An agent in Claude Managed Agents may have `web_search` or `web_fetch` set to `enabled: true` and still receive an error result for each call to it, with the session carrying on. An organization-level switch can explain this: an admin has turned that tool off, and the choice applies inside sessions too. The place to look is the web search and web fetch settings on the Claude Console's Capabilities page, `https://platform.claude.com/settings/capabilities`.